**Q: I expected `client.Beta.Deployments.Runs.List` in the Go SDK, but autocomplete shows nothing. Where do I look up runs?**

Runs live in their own service, `client.Beta.DeploymentRuns`, beside `Deployments` rather than nested under it. In the Anthropic Go SDK (anthropic-sdk-go), this beta service has only two methods, and both are reads.

```go
run, err := client.Beta.DeploymentRuns.Get(ctx, deploymentRunID, anthropic.BetaDeploymentRunGetParams{})

page, err := client.Beta.DeploymentRuns.List(ctx, anthropic.BetaDeploymentRunListParams{})
```

`Get` calls `GET /v1/deployment_runs/{deployment_run_id}` and returns `*anthropic.BetaManagedAgentsDeploymentRun`. `List` calls `GET /v1/deployment_runs`, takes no positional ID, and returns `*pagination.PageCursor[anthropic.BetaManagedAgentsDeploymentRun]`. Both also return an error. To run a deployment, use `client.Beta.Deployments.Run`, since `DeploymentRuns` has no `New` method.